An on-call engineer at a streaming service wants written steps for the night a release goes wrong, including telling the people who care. She finds a model in the example deployment-orchestrator agent, included in the sample `enterprise-devops` Claude Code plugin in the plugin-structure skill of Anthropic's plugin-dev plugin. Its last phase is run only if needed:

```markdown
5. **Rollback Phase** (if needed)
   - Detect failure conditions
   - Execute rollback plan
   - Restore previous state
   - Notify stakeholders
```

In the Rollback phase the agent detects failure conditions, executes the rollback plan, restores the previous state and notifies stakeholders. A rollback strategy already exists at that point, since the agent calculates it during the first phase, Planning. Notification is listed as the final step, after the previous state is restored.